"Write out everything you thought about before choosing a label." A developer at a laundry pickup service added that line to a ticket classification prompt so that staff could check odd results.

That instruction is risky on the Claude API, since some Claude models might decline a prompt that asks them to write their reasoning. Anthropic's example ticket routing prompt avoids the problem by asking about the ticket, not about Claude's thought process:

```text
First, write a one-sentence summary of the request inside <summary> tags.
```

Staff can read that sentence beside the label in the `<intent>` tag. If they need more, the prompt may still ask Claude for a short explanation of the classification. A summary of how Claude got to the label is also available by setting `thinking: {"type": "adaptive", "display": "summarized"}` and reading the `thinking` blocks, which can be absent for simple tickets.